**Q: Isn't `/claude-api hillclimb` always the next command after `/claude-api build-eval`? The output folder is even called `hillclimb`.**

No. The right follow-on depends on why you wanted to measure your Claude app in the first place. There are four cases:

- You want to hill-climb on the eval, improving the app against its score: `/claude-api hillclimb`.
- You want to spend less while quality holds: `/claude-api cost-optimize`.
- You want faster responses while quality holds: `/claude-api latency-optimize`.
- You want to move to a newer model and have not made the move yet: `/claude-api migrate`.

A team whose only concern is slow replies, for example, goes to `latency-optimize`, even though its results sit in `.claude/hillclimb/<flow>/`. If one of these four workflows sent you into `build-eval`, you return to that workflow instead.